An operations lead at an agricultural supplier noticed that general-purpose AI models stumbled on her industry's shorthand and on the company's own internal software interfaces. She wondered whether training a smaller model on company examples could do better. According to Anthropic's July 10, 2024 announcement, fine-tuning Claude 3 Haiku in Amazon Bedrock is meant for this. Fine-tuning creates a customized version of the model, and Anthropic says it encodes company and domain knowledge. As a result, Claude 3 Haiku can excel in areas crucial to a business compared to more general models. Anthropic names three examples of domain-specific actions: classification, interactions with custom APIs, and industry-specific data interpretation. To pursue it, she would gather prompt-completion pairs, meaning inputs matched with ideal outputs, and supply them to the fine-tuning API.